A university lab technician has a Linux program that joins a Zoom session for remote experiments, but it never learns when the join succeeds or when anyone arrives. He keeps looking for a function that will tell him.

The Zoom Video SDK communicates through callbacks, so the application implements delegate interfaces, classes whose methods the SDK calls when events happen. The main event delegate derives from `IZoomVideoSDKDelegate` and is registered on the main SDK object, as the Zoom plugin's Video SDK Linux guide in Anthropic's knowledge-work-plugins repository shows:

```cpp
class MyDelegate : public IZoomVideoSDKDelegate {
public:
    virtual void onSessionJoin() override { /* Session joined */ }
    // ... many more callbacks
};

video_sdk_obj->addListener(new MyDelegate());
```

Once `addListener` has registered his class, the technician's code in `onSessionJoin` runs when the session is joined.